Science teachers using a lesson-prep tool keep asking for finished slides on renewable energy, and the tool currently returns a text outline that they rebuild by hand.

Anthropic's pre-built `pptx` Agent Skill lets Claude create the PowerPoint file. With the Python SDK and `claude-opus-5-6`, the call is:

```python
client = anthropic.Anthropic()

response = client.messages.create(
    model="claude-opus-5-6",
    max_tokens=4096,
    container={
        "skills": [{"type": "anthropic", "skill_id": "pptx", "version": "latest"}]
    },
    messages=[
        {"role": "user", "content": "Create a presentation about renewable energy"}
    ],
    tools=[{"type": "code_execution_20250825", "name": "code_execution"}],
)
```

The `container` argument names the Skill by its required `type` and `skill_id`, plus an optional `version`. The `tools` argument supplies the code execution tool, type `code_execution_20250825`, which Skills require because they run in its environment. The response includes a `file_id` for the created file, and the tool's backend downloads the content through the Files API.